**My history serializer drops block types it doesn't recognize. Now some replays to the beta Messages API get rejected after a fallback happened. Related?**

It could be. In the beta Messages API (`POST /v1/messages`), an assistant turn can hold a `fallback` block, which marks the boundary between content produced before a fallback hop and content produced after it. The server relies on that boundary to validate the turn, so send the block back in its original position.

When thinking runs sit on both sides of the boundary, omitting the block merges them into one span that the server cannot validate, and the request is rejected. Moving the block into the middle of a single thinking run is rejected too. Between non-thinking blocks, its placement has no effect on thinking validation.